A user profile ID (the `uprof_` value for one end customer) is handled differently on three Claude surfaces:

* **`/v1/chat/completions`:** a `user_profile_id` in the request body is ignored, so send the `anthropic-user-profile-id` header.
* **Amazon Bedrock:** the ID goes in the request body in place of the header.
* **Claude Managed Agents:** sessions ignore user profile IDs.